A turn-based loop is one of the four loop types that the Claude Code team describes. A user prompt triggers it, and it stops when Claude judges that it has completed the task or needs additional context. The team considers it best for shorter tasks that are not part of a regular process or schedule. To manage usage, the team suggests writing specific prompts and improving verification with skills, which reduces the number of turns.